A domain, in the Claude Cookbook guide "Content policy enforcement with Claude", consists of three data files: `schema.json`, `context.json` and `policies.md`. They supply the extraction schema, the context schema and the written policy. Although the guide's main example clears ad creatives, nothing else in its Python pipeline is specific to advertising. A different kind of content is handled by supplying its own three files.